# How to find connector calls in local session transcripts

Connectors are MCP servers that Claude apps call. To see which ones a session used, a Claude Enterprise organization can fetch the transcript from the Compliance API's local session messages endpoint, which covers sessions on users' machines (coverage of some products is in beta). The key needs the `read:compliance_user_data` scope.

**1. Raise the input cap.** Tool inputs are limited by `tool_use_input_max_bytes` and tool results by `tool_result_max_bytes`, both 10,000 bytes unless you change them. A value of `-1` selects the server maximum of about 1 MiB per string. Larger values are clamped to that maximum, and `0` is rejected with a 400.

```bash
curl --fail-with-body -sS -G \
  "https://api.anthropic.com/v1/compliance/apps/sessions/local/clls_01HxKpLmNoPqRsTuVwXyZaBc/messages" \
  -H "x-api-key: $ANTHROPIC_COMPLIANCE_ACCESS_KEY" \
  -H "anthropic-version: 2026-10-21" \
  --data-urlencode "tool_use_input_max_bytes=-1"
```

**2. Scan `tool_use` blocks.** MCP calls and results are normalized into ordinary `tool_use` and `tool_result` blocks, as are most server tool calls and results, so no special block type is involved.

**3. For Cowork and Claude Code, match the name.** Each connector tool is called under its own name, so the block's `name` follows the pattern `mcp__<server>__<tool>`.

**4. For Claude Science, match the code.** This app reaches connectors from code executed by its `repl` tool, so connector names never label a block. Parse the `input` string of each `repl` block and look for calls like `host.mcp("<server>", "<tool>", ...)`. The matching `tool_result` shows connector output only when the code printed it. Step 1 matters most here, since a long script could be cut at the default cap before the call appears.

**5. Check `truncated` before parsing.** A capped string ends on a character boundary with an appended suffix such as `…[truncated; pass tool_result_max_bytes=-1 for the server max]`. A shortened `input` is invalid JSON, so parse only blocks where `truncated` is `false`.